At an engineering contractor whose Microsoft tenant is in a US government cloud, a project manager opens the Claude Office add-in in Outlook for Mac and gets a dialog reading `Tag: 9n156`. He forwards it to IT.

The tag means that the host's auth broker can't complete. According to the Entra app guide in the claude-for-msft-365-install plugin, the cause is almost always a sovereign-cloud account hitting an app registered in the commercial cloud. Apps don't replicate across Microsoft national clouds, and Anthropic's default app exists only in the commercial one.

The fix has two parts. The admin registers the app in `portal.azure.us` instead of the commercial portal, and sets the `graph_cloud` key in the add-in manifest, for example:

```
graph_cloud=us-gov-high
```

A DoD tenant uses `us-gov-dod`.